Leaving `thinking` out of a Claude Messages API request does not mean the model runs without thinking when the model is Claude Fable 5.2. Such a request behaves as though it had been sent with `"thinking": {"type": "adaptive"}`. Adaptive is thus the thinking type in effect on Claude Fable 5.2 whenever the key is absent, and writing it out explicitly matches what the request was already doing.